**Asking one more thing after the call is over**

Mei-Lin writes scripts for a municipal library. One of them uses the Claude Agent SDK to draft a reading list by passing a prompt string to `query()`. The list arrives, the call finishes, and then a librarian asks for a version aimed at younger readers. Mei-Lin looks for a way to send a second message into the call that already ran.

What she wrote is a single-shot call: one prompt string goes to `query()`, and the call ends after Claude answers. To follow up after it has ended, she starts a new call that resumes the session, and the request for younger readers goes in that new call.

If the tool grows into a running conversation with librarians, streaming input fits better, because it keeps the session open so the application can send more than one message while it runs.